**Walkthrough: three steps to an Idira SWA token provider on a bare-metal host (Python SDK)**

A bare-metal server runs the agent for Idira Secure Workload Access (SWA) and already has a Workload Identity Federation rule matching the workload's SPIFFE ID. The goal is to call the Claude API through a token provider, a function that fetches the JWT-SVID (SWA's short-lived identity token) in code.

**Step 1: reach the SWA Agent.** VMs and bare-metal hosts use this socket; Kubernetes uses a different path.

```bash
export SPIFFE_ENDPOINT_SOCKET="unix:///run/swa-agent/api.sock"
```

Limit the processes that can reach it, because fetching the workload's JWT-SVID is all it takes to call the Claude API as the workload.

**Step 2: set the IDs.** Give the workload `ANTHROPIC_FEDERATION_RULE_ID`, `ANTHROPIC_ORGANIZATION_ID`, `ANTHROPIC_SERVICE_ACCOUNT_ID`, and `ANTHROPIC_WORKSPACE_ID`.

**Step 3: make the call.** Run `pip install spiffe`, then run this on the host:

```python
import os
import anthropic
from anthropic import WorkloadIdentityCredentials
from spiffe import JwtSource

AUDIENCE = "https://api.anthropic.com"
jwt_source = JwtSource()


def fetch_jwt_svid() -> str:
    svid = jwt_source.fetch_svid(audience={AUDIENCE})
    return svid.token


client = anthropic.Anthropic(
    credentials=WorkloadIdentityCredentials(
        identity_token_provider=fetch_jwt_svid,
        federation_rule_id=os.environ["ANTHROPIC_FEDERATION_RULE_ID"],
        organization_id=os.environ["ANTHROPIC_ORGANIZATION_ID"],
        service_account_id=os.environ["ANTHROPIC_SERVICE_ACCOUNT_ID"],
        workspace_id=os.environ.get("ANTHROPIC_WORKSPACE_ID"),
    ),
)

message = client.messages.create(
    model="claude-opus-5-6",
    max_tokens=1024,
    messages=[{"role": "user", "content": "Name three prime numbers."}],
)
print(next(block.text for block in message.content if block.type == "text"))
```

`JwtSource()` connects to the socket from step 1. The braces around `AUDIENCE` are needed because `audience` is a set of strings. The function is passed without parentheses, and the SDK invokes it every time a new access token is required. A reply from Claude shows that the setup works.